**Q: We want to bring another system into the claude-for-manufacturing consolidated dataset. What does the mapping have to satisfy?**

The plugin's `custom-connector` skill maps a new system onto the consolidated dataset schema, and the contract sets three requirements.

First, every mapped row carries the columns that all rows carry, including `source_system` and `source_ref`. Second, keys map to a pair of columns and not to a single one. The new system's own identifier goes in the verbatim column, such as `part_number_verbatim`, and the normalized form, such as `part_number`, comes from the ladder, the documented sequence of steps that normalizes keys. Third, a field with no home in the schema does not go in. Either the schema gains the field with a version bump, or the field stays out.